When a biotech supplier rolled out Claude Enterprise (claude.ai) to its staff, an engineer copied a role dropdown from the company's older Claude Console tooling into a new provisioning form. It offers `user`, `claude_code_user`, `developer`, `billing` and `admin`.

Those five names are the roles of a Claude Console organization, and they don't carry over. Claude Enterprise organizations have a different set of roles, and the API can assign only two of them: `user` and `managed`. The Enterprise form should therefore offer those two values and keep the Console list for Console organizations only.

The credential differs too. Member and invite calls for a Claude Enterprise organization use a scoped key that the primary owner creates in claude.ai with the matching scopes, not an `sk-ant-admin` key. Current SDK releases have these endpoints under `client.beta.organization`.